**Q: I'm picking up an unfamiliar codebase and would love it if Claude Code taught me a bit as it works. Can I turn that on in settings?**

Select the built-in Explanatory output style, which adds educational insights between tasks. An output style is a saved set of instructions that changes Claude's role, tone, and output format, and the `outputStyle` key chooses one by name. Add this to `settings.json`:

```json
{
  "outputStyle": "Explanatory"
}
```

The key is valid in user, project, local, and managed settings files, so it can go in `~/.claude/settings.json`, `.claude/settings.json`, or `.claude/settings.local.json`. Without the key, Claude Code uses its default style.